An admin who removes a departing member from a Claude Platform workspace may find that an older API key still authenticates afterward. A key with no owner is unaffected by the removal, and ownerless legacy keys of this kind are called workspace keys. The outcome differs in the Claude Code workspace: every key there is bound to its creator, so removing that member makes the key stop working.